Code that edits earlier conversation content may start getting 400 errors from the Claude API's prefix check. Returning to Claude Fable 5.1 may silently lose thinking blocks, since most models can't read the newer ones. A declared `computer_20251124` tool may fail anywhere but Amazon Bedrock. An advisor tool setup (beta) may be rejected because the executor model now needs a Claude Fable 5.2 or Claude Mythos 5.2 advisor. These four symptoms are the breaking changes that come with upgrading from Claude Fable 5.1 to Claude Fable 5.2.